Does It Make Sense? is a plugin listed in the Claude marketplace on claude.com. Its maker is Lex from SigmaStudioz, who is credited both in the listing's description and in its "Made by" line. The listing marks the plugin as "Anthropic verified". The plugin's stated purpose is to review builds that already exist and compare their behavior with their goal.